Confirming which keywords actually bring visits and conversions takes real organic traffic data, so keyword targets are checked against product analytics when those are connected. Search volume, difficulty scores, ranking positions and other keyword data come in automatically from connected search engine optimization (SEO) tools, which also show where a site's rankings are rising or slipping. Both uses of connected tools are part of the keyword research step in `/seo-audit`, a skill in Anthropic's Marketing plugin (anthropics/knowledge-work-plugins).